**Asking cited questions about a cached long document in Claude**

To get cited answers from a long document while reusing its cached content across requests, a Claude Messages API call needs one document block followed by the question as text. Both features are configured on that single block: `"citations": {"enabled": True}` for citations and `"cache_control": {"type": "ephemeral"}` for prompt caching. In this Python snippet, `long_document` is a string long enough to meet the minimum cacheable length, and `content` becomes the user message's content:

```python
content = [
    {
        "type": "document",
        "source": {"type": "text", "media_type": "text/plain", "data": long_document},
        "citations": {"enabled": True},
        "cache_control": {"type": "ephemeral"},
    },
    {"type": "text", "text": "What does this document say about API features?"},
]
```